**Q: AWS admin here. What exactly does the Claude for M365 wizard create in IAM when we pick Bedrock direct, and with which permissions?**

A: On the Bedrock direct path, where the Office add-in authenticates via Microsoft Entra ID and calls Amazon Bedrock without intermediaries, `/claude-for-msft-365-install:setup` creates two things in your AWS account:

- An IAM OIDC identity provider that trusts Microsoft Entra ID tokens.
- A role with the `bedrock:InvokeModel` and `bedrock:InvokeModelWithResponseStream` permissions, and a trust policy scoped to the Claude add-in's application ID.

The wizard also generates the add-in manifest and handles Azure admin consent. That trust policy scopes by application, not by user: it accepts any ID token that Entra ID issues in your tenant for that application ID, unless you narrow token issuance by requiring assignment in Entra ID.